The Research gaps summary is a part of the memo produced by the legal-clinic plugin's memo skill in Anthropic's claude-for-legal repository. It collects every `RESEARCH NEEDED` block, the markers that state what law the student still has to find, into a single list. The stated purpose is to let the student work through the gaps systematically and run the `/research-start` command on each one.